**Checklist for Claude Platform on AWS in PHP**

Three points apply before a PHP application calls Claude Platform on AWS through the Anthropic PHP SDK. First, support is in beta. Second, `aws/aws-sdk-php` is required as a soft dependency. Third, a workspace ID is supplied either in code through `workspaceId` or through the `ANTHROPIC_AWS_WORKSPACE_ID` variable. The class that all three points describe is `Anthropic\Aws\Client`, which is separate from the SDK's Amazon Bedrock clients.

```php
use Anthropic\Aws\Client;

$aws = new Client(workspaceId: $myWorkspace);
```